Crunched, an AI Excel analyst, builds financial and Excel-specific knowledge on top of Claude. The additions cover Excel modeling best practices, finance methodologies and consulting frameworks, and they include proprietary logic and a dedicated system for detecting finance-specific errors. Anthropic's case study says generalist Excel AI solutions wouldn't catch these errors. Its examples are faulty logic in net working capital estimations, missing add-backs in cashflow calculations and mislinked revenue assumptions across tabs.